**What comes back after a goal is submitted to a session**

A developer who submits a task description and a rubric to a session in the beta Claude Managed Agents API sees that same event again, echoed back with additional data. The outcome's identifier is part of that echo. The event in question is `user.define_outcome`, and the two fields to read from its echoed form are named `outcome_id` and `processed_at`.